# One name, one set of hooks: same-named plugins in Claude Code

A Claude Code plugin has a manifest name, the `"name"` value in its manifest. Two marketplaces can each offer a plugin with the same manifest name, and you can install and enable both. The `/plugin` panel then lists both copies as enabled. That listing is misleading in one respect, because Claude Code leaves out the hooks of one copy.

The limit is counted per manifest name and covers two kinds of hooks. Only one plugin with a given name registers the hooks defined in its `hooks/hooks.json` file, and only one plugin with that name loads a hooks module. The copy whose hooks are used is said to hold the name.

Which copy holds the name depends first on your organization. If its managed settings turn on one of the two copies, that copy holds the name and its hooks run. If managed settings turn on neither copy, load order decides, and the name goes to whichever copy Claude Code loads first.

The two outcomes differ in how much you can change. A holder chosen by load order can be disabled or uninstalled to make room for the other copy. A holder that managed settings turn on can't be disabled by you. As long as both copies are installed, the hooks of the other copy remain off.